In the headline active user counts for a Claude Enterprise organization, a user is active when they have token consumption. That test is applied to the single day, a rolling 7 days and a rolling 30 days, producing `daily_active_user_count`, `weekly_active_user_count` and `monthly_active_user_count`. Seats currently held by members appear as `assigned_seat_count` and outstanding invitations as `pending_invite_count`, unless an RBAC group filter makes those two null. All five fields sit in each `AnalyticsSingleDayActivitySummary` entry from `GET /v1/organizations/analytics/summaries`, the Claude API's Get Activity Summaries call, which needs a `read:analytics` key.